**Reporting the bills left out of a payment run**

A bill that drops out of a payment batch without notice ends up late, so Claude is told to name every bill it excludes and give the reason. Four conditions trigger exclusion automatically: the bill is in active dispute, its total is low-confidence, it has exceptions that are still unresolved, or it was already paid by card through Ramp or Expensify. These exclusion rules and the duty to report them are set by the ap-processor skill in Anthropic's Small Business plugin.